No effort level lets Claude Sonnet 5.6 run with thinking off, because its adaptive thinking is always on. Teams migrating code that disabled thinking on an earlier model should begin with `low` effort, sent in the Messages API as follows:

```json
{"output_config": {"effort": "low"}}
```

They also need to delete one thing from the request. A thinking type of `"between_tools"` or `"disabled"` triggers a 400 error on Claude Sonnet 5.6, so remove the `thinking` field, which C# and Go code spells `Thinking`.